**The Claude ecosystem for legal**

The Claude ecosystem for legal is the name that Anthropic's guide "Claude for the legal industry" gives to the set of Claude tools for legal work. By the guide's account it spans four kinds of component: connectors, plugins, partner MCP apps (MCP stands for Model Context Protocol), and pre-built agent roles. These components are for three kinds of work, which the guide lists as in-house, law firm, and compliance work.